A session's event history in Claude Managed Agents stores the system prompt and user messages. They are returned by `events.list()` and are included in compaction summaries. An API key written into either place is durably persisted and can be read through the API for the life of the session. For that reason, do not embed API keys in the system prompt or in user messages as a workaround for giving an agent a secret.